**Q: How can I tell whether a plugin in our marketplace has files in LFS? I don't own the repo.**

You can check from the git host's website. Open the branch or commit that your marketplace uses, then read the `.gitattributes` files and look for this text:

```
filter=lfs
```

There can be more than one `.gitattributes` file, so look through each of them.

The check is worth doing because Claude Desktop on 3P installs a placeholder for any plugin file stored in Git Large File Storage (LFS). A hook that needs such a file stops working, which can let Claude take actions the hook should block. If you find `filter=lfs` lines, ask the repository's owner to restore the files as regular files.